Reusing an existing summary carries no extra compaction charge in the Claude Messages API. When a request merely re-applies a previous `compaction` block from threshold compaction (automatic summarization, beta header `compact-2026-01-12`), the top-level usage numbers remain correct. To tell whether a request produced a new summary, look for an entry typed `compaction`, which is listed only for newly triggered compactions. The place to look is `usage.iterations`, included on all responses while the beta is enabled.